During a live workshop on building a trivia-night bot, the instructor wants to project the raw traffic between the terminal and the Claude API. Her plan was to pipe everything through a `sed` expression that blanks out her key before it reaches the screen.

That filter is unnecessary with the `ant` CLI. The `--debug` flag prints the HTTP request and response to stderr, and the CLI redacts API keys in that output. The CLI sends the key in the `Authorization` header, so that line shows a placeholder. For the beta agents resource, the command and the relevant line are:

```bash
ant --debug beta:agents list
```

```text
Authorization: Bearer <REDACTED>
```

The audience still sees that the request uses a bearer-style `Authorization` header. The rest of the trace is the exact request and response, headers and body, so prompts and replies are displayed too.